**When do Keycloak users for brand-new agents get created?**

*Our operator hasn't finished their side yet, but a team already wants to build a new agent against the MCP server.*

That team may have to wait. When Keycloak is the authorization server for a self-hosted Claude Managed Agents deployment, every agent and subagent has its own Keycloak user, and the timing depends on whether the agent exists already. Existing agents get their users during your setup, with IDs and scopes from the operator. New agents get theirs once the operator has set up their server. Before that point, the deployment can refuse to save an agent that names the MCP server. After the operator is done, repeat the same steps for each new agent: add the user, assign its roles and link it to the deployment's identity provider.